**Sending HTTP requests from a Claude Code mod**

An outgoing request body of more than 4 MiB makes a Claude Code mod's HTTP call reject, and the size is measured in characters. Two other bounds apply to the same call. No more than 5 redirects are followed, and the whole call has 30 seconds, a total that covers the redirects and the body. All three limits are per call to `$.http.fetch` in the mods API.